**Q: We're adapting the commerce-agents merchant agent. When an operator asks for a discount deeper than the cap allows, why not just stage it and let the guardrail reject it, or clamp it to the cap?**

Anthropic's pricing-promotions skill rules out both shortcuts. For an ask past a cap (`max_price_delta_pct` for permanent moves, `max_promotion_discount_pct` for promotion depth), it tells Claude to name the cap, propose a figure inside it, either in the text or as a chip, and stage that figure once the operator picks it. The skill gives its reason: staging the over-cap figure to see whether it passes, or staging the capped figure in its place unasked, "takes the choice away from them." Nothing is staged until the operator has chosen the in-cap figure.